**`disableNonessentialTelemetry`: default and console switch**

`disableNonessentialTelemetry` is a Claude Desktop on third-party (3P) key that, when `true`, stops automatic plugin updates in Code sessions along with product analytics and Claude Code's other nonessential requests to Anthropic. How it gets set depends on the way the organization manages the app. With a bootstrap server, the key defaults to `true`. With the Enterprise Admin Console, an administrator goes to the **Telemetry & updates** page and turns on the **Block nonessential telemetry** switch.